A buyer handed a confident-looking list of supplier quality requirements will not re-check it, so a wrong list does more harm than an openly admitted gap. This is why guessing at a typical list of quality clauses is ruled out. If the clause set recorded by the `onboarding` skill cannot be reached, the clauses on the current part record are to be listed instead, with the entire set marked unverified. Claude receives this instruction from the supplier-quote-request skill in the Claude for Manufacturing plugin.